`logger.child({ name: "Anthropic" })` produces a pino child logger that the Anthropic TypeScript SDK accepts in its `logger` client option. Pairing it with `logLevel: "debug"` sends all SDK log messages to pino.

```typescript
import pino from "pino";

const logger = pino({ level: "debug" });

const client = new Anthropic({
  logger: logger.child({ name: "Anthropic" }),
  logLevel: "debug"
});
```

Expect message text only. Pino doesn't print the headers and bodies of the SDK's HTTP requests and responses.